Community theaters write grant pitches and programs with a vendor's Claude tool, which uses the Global endpoint. The vendor's developer wants retained data in its own bucket and a way to look into possible misuse.

For Enterprise Frontier Safeguards (EFS) on Claude models on Google Cloud (Google managed), in beta (Preview), this `main.tf` goes beside the `module` folder unpacked from Anthropic's Terraform module:

```hcl
module "anthropic_cms" {
  source           = "./module/cms-setup"
  project_id       = "BUCKET_PROJECT_ID"
  anthropic_org_id = "YOUR_ANTHROPIC_ORGANIZATION_ID"
  contents         = "records_transcripts_cases"

  buckets = {
    global = {
      name           = "YOUR_BUCKET_GLOBAL"
      location       = "us-east4"
      endpoint_group = "global"
    }
  }
}

output "anthropic_enrollment" { value = module.anthropic_cms.enrollment }
```

`project_id` names the project that holds the bucket, and the organization ID is at platform.claude.com/settings/organization. The `contents` line should stay so that misuse can be reviewed. With it, the bucket holds records (encrypted copies of prompts and responses), Safety Cases, and readable text copies of flagged prompts and responses.